**Q: Script calls `claude project purge` and now prints a notice. Broken?**

It isn't broken. Claude Code 2.1.288, released October 2, 2026, renamed the command from `claude project purge` to `claude purge`. The old name still works, and the notice you see is what it prints when you use it.

```
# new name, from 2.1.288
claude purge

# old name, still works and prints a notice
claude project purge
```

Your script can keep running as written. To move to the new name, replace `claude project purge` with `claude purge`, after confirming with `claude --version` that the machine running the script has version 2.1.288 or later.